**One type definition for request and response `content`?**

*I'm modeling Claude Messages API payloads in my own types and declared `content` as a string everywhere. Requests work, but reading responses fails. What did I get wrong?*

The two directions differ. In a Messages API request, a message's `content` can be either a string or an array of blocks, so your string worked:

```json
{"role": "user", "content": "Hello, Claude"}
```

A response has an array of blocks in `content`, even when the reply is one short line:

```json
"content": [{"type": "text", "text": "Hello!"}]
```

Type the request field as string-or-array and the response field as an array of blocks.